Before pushing a new setting to eighty laptops, Jonas, a DevOps lead at a travel startup, wants to see it work on his own Mac. The goal is a button in Claude Desktop that builds a fresh machine and opens Claude Code on it over SSH.

He can try an `sshHostCommands` entry locally by adding it to `~/.claude/settings.json` (`%USERPROFILE%\.claude\settings.json` on Windows). This example is for macOS and Linux:

```json
{
  "sshHostCommands": [
    {
      "id": "devbox",
      "name": "Dev box",
      "command": "acme-dev create",
      "startDirectory": "~/project"
    }
  ]
}
```

`acme-dev create` stands for his own tool, and `startDirectory` is the folder that Desktop selects on each machine the command makes. **Create Dev box** should appear under **SSH** or **Other machines** in the environment selector, provided local sessions are on and his version and account qualify. He deletes test machines with his tool, because Desktop doesn't.